First activity and last activity are bounded by different filters when a Claude Enterprise team lists on-machine sessions through the Compliance API. A window on when sessions began uses the `created_at` parameters. Catching everything that made a Claude API inference call since the previous polling pass, however long ago it began, calls for a bound on the latest call, inclusive of the given time. That bound is `updated_at.gte` on `GET /v1/compliance/apps/sessions/local`, and it combines with `created_at` filters without changing ordering or paging.